**Enrolling a user profile's end user in a program**

To have the end user represented by a user profile enroll in a program, a caller of the Claude API asks the beta Create Action URL endpoint (`POST /v1/user_profiles/{user_profile_id}/action_urls`) for a link with the enrollment action. The body of that request is:

```json
{"action": {"type": "enroll_end_user"}}
```

The inner object, whose `type` is `"enroll_end_user"`, is called `BetaUserProfileEnrollEndUserAction`.